**Which devices can send files from Claude to connected apps**

A software developer moves among a laptop, an Android phone and a browser during the day. She wants Claude to send a report to a connected app and needs to know where that request can be made.

Claude's connector file transfers, which send a user's files to supported connected apps and save files from them, are generally available in these places:

- the web
- Claude Desktop
- iOS
- Android
- Claude Code, except Claude Code on the web

The developer can make the request from Claude on the web, from Claude Desktop on her laptop, or from her Android phone. Claude Code is covered too, with one exception: Claude Code on the web does not have file transfers. That exception is distinct from Claude on the web, which does have them.